The sign-in step of adding a Claude connector sends the user to the outside service's sign-in page. On claude.ai that page opens in the same browser tab. From the Claude desktop app it opens in the user's browser. There the user signs in, reviews the access Claude asks for, and approves it. One exception applies: a connector that doesn't use sign-in connects as soon as the button is selected, with no page to visit.